List Connector Requests is an endpoint in the Claude platform's beta Connector Requests API, which manages members' requests for directory connectors. A `GET` call to the base path returns the organization's Connector Requests. The ordering follows request time: whichever was most recently requested appears first in the list.

```
GET /v1/organizations/connector_requests
```